An expense-report app converts foreign receipts with an exchange-rate lookup. Its developer wants Claude to work out the currency and date first, and has written a retry loop for the times when the lookup's arguments arrive in the wrong shape.

Two Claude API features replace that workaround. For reasoning ahead of the call, set `tool_choice` to `auto` and state in the prompt when the tool should be called, for instance "Call the rate lookup whenever a receipt isn't in the home currency." The values `auto` and `none` both work with adaptive thinking and with extended thinking, which is deprecated. Forcing the call with `any` or `tool` would yield no thinking block under adaptive thinking and a 400 error under extended thinking.

For the shape, strict tool use or structured outputs guarantees the form of the tool input or the answer.